**Why Terraform ignores the profile that you selected**

Suppose `ANTHROPIC_PROFILE` is set, yet Terraform authenticates to Anthropic with an API key. The cause is the credential lookup order of the Anthropic Terraform provider, where the first match wins. A `profile`, `api_key`, or `auth_token` argument in the provider block comes first. `ANTHROPIC_API_KEY` is second and `ANTHROPIC_AUTH_TOKEN` is third, so either one beats the profile named by `ANTHROPIC_PROFILE`, which is fourth. Federation environment variables rank fifth and the active profile ranks last. Setting `profile` in the block puts that profile ahead of an exported key.